# Troubleshooting rejected requests on Claude Models on Google Cloud (Anthropic managed)

These entries apply to the Google Cloud platform operated by Anthropic, not to Google's Vertex AI.

**A 400 appears after adding `eager_input_streaming`.** This field belongs to fine-grained tool streaming, which the platform supports. When the field itself draws a 400, leave it off the request.

**A request with `speed: "fast"` fails with a 400.** Look at the model first. Claude Opus 4.6 returns a 400 for this fast mode setting here. Claude Opus 5 is no substitute, because it has fast mode only on the Claude API (Messages and Managed Agents). Claude Opus 5.5, Claude Fable 5.2 and Claude Mythos 5.2 do have it in Messages requests. Fast mode on other models is unconfirmed.

**The API rejects the `fallbacks` field.** Server-side `fallbacks` is in beta on this platform, and the beta includes the `"default"` form on Claude Sonnet 5.5. If the field is refused, remove it and use the SDK's `BetaRefusalFallbackMiddleware` instead.

**The computer use tool `computer_20251124` is refused.** Computer use works on this platform, but four models reject that tool version here: Claude Fable 5.2, Claude Mythos 5.2, Claude Opus 5.6 and Claude Sonnet 5.6. Switch to `computer_toolset_20260801`. Beyond those known rejections, the tool versions that the platform accepts are unconfirmed. Moving a Claude Fable 5.2 or Claude Mythos 5.2 workload to the first-party Claude API won't help, since those two models reject `computer_20251124` on every platform except Amazon Bedrock.